**The Owner role and organization plugins on Team and Enterprise**

An Owner on a Claude Team or Enterprise plan can distribute a plugin to the organization's members. A plugin is a folder that packages skills, MCP connectors, commands and agents so that people add them together. The Owner has two options: make the plugin available to members, or have it installed by default for them. If the plugin bundles a remote MCP connector, on claude.ai and in Cowork an Owner also adds that connector for the organization, and members then connect with their own account.